**Q: After I edit a Claude Tag Bundle through the API, do I just get an empty OK, or is there something in the response I can parse?**

You get the Bundle back. A successful (200) call to the Claude API's beta Update Bundle endpoint, `POST /v1/organizations/claude_tag/bundles/{bundle_id}`, returns a `BetaClaudeTagBundle` object, which represents a named set of access that Claude can use in a Slack channel or workspace. With placeholder values it looks like this:

```json
{
  "id": "id",
  "created_at": "2019-12-27T18:11:19.117Z",
  "description": "description",
  "display_name": "display_name",
  "instructions": "instructions",
  "type": "bundle",
  "updated_at": "2019-12-27T18:11:19.117Z"
}
```

The fields shown are `id`, `created_at`, `description`, `display_name`, `instructions`, `type` and `updated_at`, and `type` has the value `"bundle"`.